`input_transformations` is also delivered on streamed Claude Messages API responses when the request carries the beta header `thinking-binding-controls-2026-08-01`. The array, which lists thinking blocks that were dropped or failed the preserved-thinking check, arrives on the `message` object inside the `message_start` event. It shows up a second time in the final `message_delta` in one case only: after a server-side model fallback that happened mid-stream.